**Q: If I botch the schema I pass to `claude -p`, does it get silently ignored?**

No. Claude Code validates the value given to `--json-schema`, the flag used with `--output-format json` to get output that conforms to a JSON Schema. If the value isn't a valid JSON Schema, `claude` exits with this message:

```text
Error: --json-schema is not a valid JSON Schema
```

The validator's diagnostic follows the message, so read that part when you correct the schema. A valid value looks like this one:

```json
{"type":"object","properties":{"functions":{"type":"array","items":{"type":"string"}}},"required":["functions"]}
```

The `format` keyword doesn't trigger the error. Claude Code accepts schemas containing something like `"format": "email"`, though it doesn't enforce `format`.